Production messages to a Claude API help-desk tool are terse and full of typos, while the eval's cases are long, tidy paragraphs. Setting a few cases beside real traffic reveals the gap. The developer then states the difference before presenting any scores, which lets readers judge how much of the result carries over to live use. Claude Platform's eval health checklist treats this comparison as the check for a realistic distribution.